A calendar reminder titled "check the logs" pops up on Dmitri's phone each morning. He is the only engineer at a small furniture retailer, and on busy days he dismisses it, so errors in the live shop go unnoticed until someone complains.

Dmitri can replace the reminder with an automated debugging workflow built as a GitHub Action. The action runs automatically every day to monitor the production environment, and it delegates the entire debugging process to Claude. Each run checks out the repository, installs dependencies and sets up Claude, then fetches the last 24 hours of CloudWatch logs with the AWS CLI. Claude finds the unique errors and attempts to fix them, and the workflow opens a pull request. To set it up, Dmitri needs AWS permissions for CloudWatch access and repository write permissions for creating pull requests.